**Lab notebook: five attempts at one remote session query**

Goal: find remote sessions (sessions that run in the cloud) with recent activity through Claude Platform's Compliance API. The endpoint is `GET /v1/compliance/apps/sessions/remote`, today is assumed to be 10 March 2024, and capitalized values are placeholders. Each rejection below is a 400 `invalid_request_error`.

**Attempt 1:** `project_ids[]=PROJECT&user_ids[]=USER&organization_ids[]=ORG`. Rejected with `project_ids[] cannot be combined with user_ids[].` A project filter excludes a user filter. It also needs one organization, and sending none or several gives `project_ids[] requires exactly one organization_ids[] value.`

**Attempt 2:** `updated_at.gte=2024-03-01T00:00:00Z` alone. Rejected, because `updated_at` filters require `order_by=updated_at`.

**Attempt 3:** `order_by=updated_at` alone. Rejected, because the dependency runs both ways: this order needs `updated_at.gte` or `updated_at.gt`.

**Attempt 4:** `order_by=updated_at&updated_at.gte=2024-01-01T00:00:00Z`. Rejected, because the first-page bound must fall within the last 30 days.

**Attempt 5:** this combination satisfies the rules.

```text
order_by=updated_at&updated_at.gte=2024-03-01T00:00:00Z&organization_ids[]=ORG
```

Notes for later:

- Attempts 2 to 4 cover the three kinds of ordering error: a filter that the `order_by` value does not allow, a missing lower bound, and a first-page bound that is too old.
- With `order_by=updated_at`, `organization_ids[]` is the only extra filter permitted, so project and user filters stay out of this query.
- The window cannot be closed with `updated_at.lt` or `updated_at.lte`, which are not available.
- This order exists for polling sessions with new activity. To read older sessions, use the default order, `order_by=created_at`.